**How do I find out which members used a plugin? My rows from the Claude plugin usage endpoint don't identify anyone.**

Rows from Get Plugin Usage (`GET /v1/organizations/analytics/plugins`) in the Claude API include a `user_id` field only when the request groups by that dimension. Add `group_by[]=user_id` and usage is broken out per member, with each row carrying a tagged user identifier in the form `user_...`. Without that grouping the field is absent. The same tagged value is what the endpoint's `user_id` filter takes, so an ID copied from a response can be reused in `filter[]` to scope a later request to that member.